**What happens when `thinking` is left out**

Leaving `thinking` (written `Thinking` in the C# and Go SDKs) out of a Claude API request gives a model-dependent result. Claude 5 and later models and Claude Mythos Preview think by default; every other model does not. For the thinking-on group, a response can open with `thinking` blocks, so code should select content blocks by `type` and not by position. Thinking also needs room in `max_tokens`, spelled `maxTokens` in Java and PHP and `MaxTokens` in C# and Go.